Alt text for an online art shop is generated by Claude and rated by a judge model. Round three's score soared after a trivial rewording. The developer mentioned her doubt in a team message, where it has already scrolled out of sight.

Eval hill-climbing, the round-by-round improvement of a Claude app against a fixed eval, gives that doubt a permanent home. When an LLM judge's score jumps more than the change could plausibly explain, the concern is recorded as a one-line `suspicious` string in that round's `summary.json`:

```json
"suspicious": "Jump too large for a rewording; judge may be rewarding captions that open with a color"
```

The note stays attached to the variant, and the full report viewer shows it as a warning badge. It accompanies a hand spot-check of a few outputs to confirm the judge is not rewarding a surface pattern.